**The tool-use loop in a Python MCP client**

A Model Context Protocol (MCP) client connects a language model to the tools that an MCP server offers. The example chatbot client in the MCP docs (2026-07-28 version) is written with the Python MCP SDK 2.4.0 or higher and calls `claude-haiku-5-5` through Anthropic's Messages API. Its `process_query` method sends the conversation to Claude and repeats the request for as long as Claude asks for tools.

The response's `stop_reason` field gives the reason Claude stopped, and it drives the loop. A value of `tool_use` means that Claude wants tools called, so the client runs them and sends another request, for at most `MAX_TOOL_TURNS` rounds (10 in this client). The values `max_tokens` and `refusal` get their own handling, since a cut-off or refused reply could otherwise pass for an empty answer. Every other value, usually `end_turn`, counts as a finished reply.

A call that returns a result becomes one `tool_result` block. The helper `tool_result_content` converts MCP content blocks into Messages API blocks:

```python
tool_results.append(
    {
        "type": "tool_result",
        "tool_use_id": tool_use.id,
        "content": tool_result_content(result),
        "is_error": bool(result.is_error),
    }
)
```

Once every call of the turn has run, two messages join the history, in this order:

```python
self.messages.append({"role": "assistant", "content": response.content})
self.messages.append({"role": "user", "content": tool_results})
```

The first is the assistant message exactly as Claude returned it, with any thinking blocks left in. The second is one user message that answers all of that message's `tool_use` blocks. The Messages API rejects a conversation in which these two do not line up.